**We run a retry loop: call Claude, validate the JSON, try again if it fails. Is that still the best available approach?**

For schema conformance there is a dedicated feature. Structured outputs in the Claude Messages API give you guaranteed, schema-validated JSON, because they make the response follow the schema that you supply. The request field involved is `output_config.format`. An `enum` in the schema also limits a value to fixed options, apart from capitalization on Claude 5.5 and earlier models.

One combination to avoid: on Claude 4.5 and earlier models, a request that sets `output_config.format` and also includes a prefill (an `assistant` message placed last in `messages`) returns a 400 error. All other models reject a prefill with a 400 error in any case.